# What to check before destroying a Claude Tag channel resource

Anthropic's Terraform provider represents a Slack channel's Claude settings as an `anthropic_beta_claude_tag_slack_channel` resource, backed by the Claude Tag API (beta, for Claude Enterprise organizations only). Destroying this resource removes the channel from Claude Tag, and no step reverses that. Settings, sessions, memory and other Claude Tag data are deleted, including for a channel that was set up without Terraform. Preparation therefore falls into two parts: making the removal possible and saving what matters.

## Making the removal possible

Deletion protection is turned off by setting `deletion_protection = false` and running `terraform apply`. The attribute belongs directly on the resource, outside `settings`.

What to do with `enabled` in that same apply depends on the configuration:

| Situation | Action on `enabled` |
|---|---|
| Usual case | Set `enabled = false` in `settings`, since the API usually refuses while Claude is on |
| Restricted compliance configuration | Leave it unchanged, since removal works while Claude is on |

## Saving what matters

Terraform's view of a channel is incomplete. Some configuration never appears in it, such as the list of plugins for the channel, and removal deletes that as well. A look at the channel in claude.ai before the final apply shows what will be lost.

Transcripts that must be kept are exported next, while the resource still exists. A transcript names its channel by agent ID, so that is the identifier to match on. After both checks, delete the resource block and apply a second time.